**Sequencing a Files migration and an SDK upgrade**

Migrate first and upgrade second when code relies on beta-era Files API types. Each Anthropic SDK has a release where its beta Files namespace switched to types matching the stable shapes, for instance C# 12.44.0 or Ruby 1.67.0. Crossing that release replaces the types your code was written against. Staying below it until the migration is done keeps the types that mirror the shapes of `files-api-2025-04-14`.